**`allowedAdminConsoleOrgUUIDs` managed setting**

`allowedAdminConsoleOrgUUIDs` is a Claude Code managed setting that was added in version 2.1.336 on December 3, 2026. It applies the settings of an organization in Anthropic's Enterprise Admin Console after sign-in. The difference from the `forceLoginOrgUUID` setting is in credentials: `allowedAdminConsoleOrgUUIDs` still allows API keys and tokens, which `forceLoginOrgUUID` does not.